Channel-only access is what Claude Tag runs with when it answers in a Slack Connect channel, a channel your Slack workspace shares with another company. Claude follows the channel's own instructions. It has no connections or repositories inherited from the workspace or the **Slack** page, and no instructions set on either of those. It also has no environment set on the scope (the **Slack** page, workspace or channel the setting belongs to), so the session runs on the standard environment.